An environment does not always constrain an agent's web tools in Claude Managed Agents (beta). When it is self-hosted, or when its networking mode is `unrestricted`, it imposes no limit on `web_fetch` or `web_search`. To tighten them, go to the agent toolset and edit the tool's entry. A C# or Go developer sets `AllowedDomains` or `BlockedDomains` there, and a Java or PHP developer sets `allowedDomains` or `blockedDomains`. These are the SDK forms of `allowed_domains` and `blocked_domains`.